A data engineer uses Claude Code on Google Cloud's Agent Platform and wants Claude Haiku 4.5 served from a particular region. She guessed a variable name by copying the pattern from her Sonnet setting, with the digits first, and cannot find that name listed anywhere.

The word order differs by family. Claude Code's region override variables for Fable and the newer Haiku models put the family name before the version:

- `VERTEX_REGION_CLAUDE_FABLE_5` for Claude Fable 5
- `VERTEX_REGION_CLAUDE_FABLE_5_1` for Claude Fable 5.1
- `VERTEX_REGION_CLAUDE_FABLE_5_2` for Claude Fable 5.2
- `VERTEX_REGION_CLAUDE_HAIKU_4_5` for Claude Haiku 4.5
- `VERTEX_REGION_CLAUDE_HAIKU_5_5` for Claude Haiku 5.5

She needs `VERTEX_REGION_CLAUDE_HAIKU_4_5`, set to her region. One Haiku model is the exception: Claude 3.5 Haiku keeps the version first, as `VERTEX_REGION_CLAUDE_3_5_HAIKU`.